The `/claim-chart` skill in Anthropic's litigation-legal plugin biases its default toward over-flagging gaps in proof. It reasons that under-flagging a gap is a one-way door, and gives three examples: a complaint filed without plausibility on an element, an MSJ (motion for summary judgment) response served without evidence for a disputed element, and a case tried without proof of damages. Over-flagging, by contrast, is a two-way door, because the attorney clears flags in review.